Tracing a material lot back to its receipt cannot be done from an Infor M3 receipt alone, since receipts in that ERP system carry no lot. For plants on Infor M3, Claude for Manufacturing handles the gap by asking which receipt belongs to the lot and holding the connection as unverified until confirmation arrives. The instruction appears in the input list of the root-cause-capa skill, which points to `../../shared/erp-connectors.md`.